**Everything I read pushes adaptive thinking, but the Claude model my Go batch script uses predates Opus 4.6 and Sonnet 4.6. How do I enable reasoning there?**

Models older than Opus 4.6 and Sonnet 4.6 take a fixed thinking budget, a token count for reasoning. In the Anthropic Go SDK you set it with `anthropic.ThinkingConfigParamOfEnabled(N)`. Two limits apply: `N` must be at least 1024, and it must be smaller than `MaxTokens`.

```go
// inside anthropic.MessageNewParams:
MaxTokens: 16000,
Thinking:  anthropic.ThinkingConfigParamOfEnabled(4096),
```

Here 4096 clears the minimum and stays under 16000, while a budget of 16000 would break the second rule. Plan to drop this call when upgrading: it is deprecated on Opus 4.6 and Sonnet 4.6, and returns a 400 on Opus 4.7+, Sonnet 5+ and Fable / Mythos 5/5.1/5.2.